How many follow-up directions an estate brief's closing message lists depends on what data came back. A run that reached something offers at least two. Sources that never answered shrink the list, and padding it with dead ends is ruled out. If there is no material to explore at all, the only offer is the manual fallback already owed to the advisor, such as asking for a document to upload. These limits come from the estate-and-tax-brief skill, one of the workflows in Anthropic's Claude for Financial Advisors plugin.